**Q: My MCP server sometimes needs the user to confirm an action halfway through. How can it tell whether the client on the other end is able to ask them?**

Check the client's declared capabilities. In Model Context Protocol (MCP) version `2026-07-28`, a client that can gather additional input from the user when the server requests it declares the `elicitation` capability in the request's `_meta`:

```json
"io.modelcontextprotocol/clientCapabilities": {
  "elicitation": {}
}
```

Elicitation is the client primitive that lets servers request more information from users or ask for confirmation of an action. Servers make that request with the `elicitation/create` method, delivered through the Multi Round-Trip Requests pattern. Because clients declare capabilities on every request, your server can read this field from the request that it is processing.